**Worked example: leaving Claude Code 2.1.340 to run unattended**

A developer named Priya, who has a Team login, leaves several pieces of work running in Claude Code 2.1.340 while she is away. Each one meets a rule that this release introduced.

Her cloud scheduled task reaches a point where Claude asks to open a web page. Priya is not there to reply. Because nobody answers, Claude searches for the page instead.

A second session runs in auto mode with an MCP server that supplies browser actions, and Priya has a rule that allows them. Auto mode's safety check flags one Playwright click. The click is blocked despite her rule, since 2.1.340 blocks flagged browser and simulator actions from MCP servers even if a rule allows them.

Later her Team login expires. She has a Console sign-in saved, but Claude Code now usually stops at this point instead of continuing on that sign-in. The same holds for Enterprise logins.

A colleague then signs the computer in to a different account, and Remote Control stops. If Remote Control is started in the desktop app, it begins without earlier messages that belong to another account.

On her return, Priya tidies up in Claude Code on the web and archives an idle cloud session that still has background tasks running. The confirmation is usually skipped in this situation, and archiving can stop those tasks.